`AskUserQuestion` is the tool that QuickDesign's UGC video pipeline tells the agent to use when more than one video model is viable for a request. The agent must not pick silently. It presents the tradeoff with `seedance-2.0-r2v` listed first and marked `(Recommended)`. The QuickDesign skill adds that `seedance-2.0-i2v` is not offered as a default-tier alternative and is surfaced only if the user named it themselves.